Some protections on a self-hosted Claude Managed Agents server act up front. To restrict which hosts a sandbox can contact, there is the egress gateway. To keep secrets away from an agent's prompt and sandbox, there are credential vaults. To rule on a tool call ahead of its execution, there are permission policies. Looking back over sessions at what the agent actually did is the job of a further control that combines with all three: risk detection.